`"completed"` is the status a Model Context Protocol (MCP) server gives a task once the underlying request is finished, under SEP-2663 (Tasks Extension, created 2026-04-27, Final; the current specification governs). The server stores the final `CallToolResult`, and the next `tasks/get` response inlines it in the task object's `result` field:

```json
{
  "resultType": "complete",
  "taskId": "786512e2-9e0d-44bd-8f29-789f320fe840",
  "status": "completed",
  "createdAt": "2025-11-25T10:30:00Z",
  "lastUpdatedAt": "2025-11-25T10:50:00Z",
  "ttlMs": 3600000,
  "pollIntervalMs": 5000,
  "result": {
    "content": [{ "type": "text", "text": "Hello, Luca!" }],
    "isError": false
  }
}
```